**Q: Session's called "release notes", with a space. How do I @-mention it?**

Wrap the name in double quotes after the `@`:

```text
@"release notes"
```

In Claude Code, a session mention names the target of a cross-session message, and quotes are needed whenever the name contains a space or any character other than letters, digits, hyphens and underscores. A name like `api-worker` works bare as `@api-worker`, because it uses only letters and a hyphen. If you choose the session from the typeahead rather than typing the whole mention, Claude Code adds the quotes for you. Mentioning sessions with `@` requires Claude Code v2.1.232 or later.